**Q: Each of our customers would bring their own URL or OAuth client when connecting our MCP server to Claude. Is there a setting I can just switch on?**

A: The type that fits is `custom_connection`, but it isn't supported by default. It lets a custom URL or OAuth client credentials be entered at connection time, and getting it requires contacting Anthropic at `mcp-review@anthropic.com`. On a listing, it works with the Universal URL and URL pattern options but not with Multiple URLs. For a URL pattern, prefer a Client ID Metadata Document first and Dynamic Client Registration second, and use credentials entered at connection time only if your customers' authorization servers support neither.